Restaurant suppliers send price sheets in a dozen formats, and a developer at a food-ordering app wants an agent to write and run cleanup scripts on them. He doesn't want model-written commands running on his laptop, and he has started renting a virtual machine to reset by hand.

With Claude Managed Agents, Anthropic's hosted agent, that machine is unnecessary. A session is one run of the agent, and Anthropic provisions a sandboxed container per session. The agent's tools execute inside that container. The developer describes the sandbox in an environment config and lists the tools in an agent config.

One condition changes the location. If the environment is `self_hosted`, the tools execute on the developer's own worker instead of in Anthropic's container.